**Questions and answers on handling Zoom RTMS messages**

These answers reflect the guidance on Zoom RTMS (Realtime Media Streams) in the Zoom plugin for Claude, located in Anthropic's `knowledge-work-plugins` repository.

*Is writing WebSocket code by hand the only option?* No. The plugin offers two approaches. It marks the SDK, `@zoom/rtms`, as best for most use cases and a manual WebSocket implementation as best for full protocol control.

*How does the example code tell media types apart?* It parses every WebSocket message as JSON, then dispatches on the `type` field to a separate function for each kind.

```javascript
function handleRTMSMessage(message) {
  switch (message.type) {
    case 'audio':
      processAudio(message);
      break;
    case 'video':
      processVideo(message);
      break;
    case 'transcript':
      processTranscript(message);
      break;
  }
}
```

*What does `processAudio` do?* It decodes base64 data into a buffer and forwards the chunk to a transcription service, describing it as PCM 16-bit audio at 16kHz in mono. The plugin mentions OpenAI Whisper and Deepgram as examples of such a service.

```javascript
const audioBuffer = Buffer.from(message.data, 'base64');
transcriptionService.processChunk(audioBuffer, {
  sampleRate: 16000,
  channels: 1,
  format: 'pcm_s16le'
});
```

*Can a video frame go straight to AI analysis?* In the example it is decoded first. Frames arrive as base64 data encoded in H.264, and decoding them requires ffmpeg or similar. The decoded frame is then passed on for work such as face detection or emotion analysis.

```javascript
const videoFrame = Buffer.from(message.data, 'base64');
const decodedFrame = h264Decoder.decode(videoFrame);
aiProcessor.analyzeFrame(decodedFrame, {
  width: message.width,
  height: message.height,
  timestamp: message.timestamp
});
```

*What else does a video message carry?* Besides `data`, it includes `width`, `height` and `timestamp`, which the example forwards with the frame.